**How do I get my TypeScript app onto Claude API version `2026-10-21`?**

Upgrade the Anthropic TypeScript SDK (`@anthropic-ai/sdk`) to version 1.0.0, the first release to use `2026-10-21`. Each request to the Claude API runs against an API version. With this SDK, the version your requests use is the one that was current when the SDK's major version was released. Moving to a newer API version therefore means upgrading to a new major version of the package.

Keep the two identifiers apart: `1.0.0` is the SDK's package version, and `2026-10-21` is the API version. Anthropic's guide "Migrating to API version 2026-10-21" explains how to carry out the upgrade.